**Settings precedence in Claude Code**

Settings precedence is the ranking that decides which Claude Code settings source wins. Managed settings and the `--settings` flag rank above `.claude/settings.local.json`. That file ranks above `.claude/settings.json`, which in turn ranks above `~/.claude/settings.json`. For most single-value keys, such as `model`, Claude Code uses the highest-ranked value. Most lists, such as `permissions.allow`, are merged across files instead.